An IT administrator at a design firm gets two tickets about Claude Cowork. One employee sees no way to let Claude run without any prompts. Later, another reports that the control under the message box for choosing how often Claude asks isn't there at all.

Both symptoms trace to the organization's settings. On Team and Enterprise plans, an admin decides which Cowork approval modes members get. **Automatically approve** appears unless it's off for the organization. **Skip all approvals** works the other way and appears only after an admin allows it, which explains the first ticket. When neither of those modes is available, the approval mode picker doesn't appear, which explains the second. This describes accounts where Chat and Cowork are separate options. Before allowing Skip all approvals, the administrator should weigh that it can put data at risk.